**Q: I installed the litigation-legal plugin from claude-for-legal but never set up my profile. Can I still try `/claim-chart`?**

Yes. If the practice profile `CLAUDE.md` still contains `[PLACEHOLDER]` markers, the skill offers two choices. You can run `/litigation-legal:cold-start-interview`, which takes about 2 minutes and configures the profile, or you can say "provisional". Provisional mode builds the chart on generic defaults: US jurisdiction, middle risk appetite, lawyer role and no practice-level playbook, working from the matter's pleadings and the elements as pleaded. Claude is told to tag the reviewer note and every row `[PROVISIONAL]`, and to close the output by recommending the cold-start interview for results calibrated to your practice.